Upgrading to a freshly adopted Claude model while leaving an old sandbox version in the request is a risk, since compatibility between older versions and newer models is not promised. A developer in that position confirms which tool versions and API support apply, and favors the most recent version their integration can handle. This applies to the Claude API code execution tool. Anyone whose requests still use the Python-only type, `code_execution_20250522`, has a documented migration path to the latest version.